# Troubleshooting: ultrareview finished but no comment appeared on the pull request

**Applies to:** ultrareview in Claude Code (research preview), the cloud review run with `/code-review ultra`, when posting findings to a `github.com` pull request on v2.1.227 or later.

**Cause: the posting option wasn't selected.** An interactive run posts only if **Run and post the findings to the PR as me** is chosen in the launch dialog. Typing `/code-review ultra 1234 --post` preselects the option, but Claude Code still asks before it launches.

**Cause: the session ended too soon.** In an interactive session, the post starts at the moment the findings arrive, and the posting choice lives only in that session. Ending the session while the review is still running means Claude Code posts nothing. Resuming the conversation later doesn't restore the choice. On the next run, keep the session open until the review completes.

**Cause: the review ran through `claude -p`.** With `claude -p '/code-review ultra'`, Claude Code exits ahead of the findings and has nothing to post. For non-interactive use, run the `claude ultrareview` subcommand with `--post`. Supplying the flag there counts as your consent, and Claude Code asks no further question before posting.

**Cause: the environment doesn't support posting.** The comment is created by the Anthropic API rather than by your computer. Claude Code sends the API the review's session ID, and the API posts the review's stored findings using the GitHub account connected to Claude. Check three things:

- You have the same claude.ai sign-in that the review itself requires.
- You aren't on a third-party provider, where posting is unavailable.
- `CLAUDE_CODE_DISABLE_NONESSENTIAL_TRAFFIC` isn't set.